**Questions and answers: organizing agents and skills by technology or by workflow**

The answers below come from component-patterns.md, a reference in the plugin-structure skill of Anthropic's plugin-dev plugin for Claude Code.

**Which agent pattern fits a plugin centered on particular technologies?**
Capability-based organization does. The `agents/` directory holds files such as `python-expert.md`, `typescript-expert.md`, `api-specialist.md` and `database-specialist.md`. The reference names three situations for it: technology-specific agents, a domain-expertise focus and automatic agent selection.

**What is the pattern for skills about technologies?**
It is called tool-based organization, and it gives each tool or technology a skill of its own. The examples are `docker`, `kubernetes` and `terraform`. Each has a `SKILL.md` and a supporting file: `references/dockerfile-best-practices.md`, `examples/deployment.yaml` and `scripts/validate-config.sh` respectively. It suits tool-specific expertise, complex tool configurations and tool best practices.

**Do agents and skills both have a workflow-based pattern?**
Yes, but the unit differs. Agents are divided by workflow stage, while each skill covers a complete workflow.

**What do workflow-based agents look like?**
There is one file per stage: `planning-agent.md`, `implementation-agent.md`, `testing-agent.md` and `deployment-agent.md`. The arrangement is meant for sequential workflows, stage-specific expertise and pipeline automation.

**What do workflow-based skills look like?**
The examples are `code-review-workflow`, `deployment-workflow` and `testing-workflow`. The `deployment-workflow` skill, for instance, pairs its `SKILL.md` with `pre-deploy.sh` and `post-deploy.sh` in a `scripts/` folder. Multi-step processes, company-specific workflows and process automation are the listed uses.